**Q: With the sample judge prompt in k12-teacher-skills, if the model's chat reply says it included something, the judge gives credit for it, doesn't it?**

Not for criteria outside the `M` bucket. The sample LLM-as-judge system prompt in the evals README of anthropics/k12-teacher-skills gives the judge three inputs: the lesson-plan documents as attached files, the model's final chat response, and a rubric. Only criteria in the `M` (Model Scaffolding) bucket are graded against the chat response. Everything else is graded against the documents, and a claim in the chat does not count. The rule reads:

```
  - Judge criteria in the `M` (Model Scaffolding) bucket against the chat
    response. Judge all other criteria against the attached documents — the
    content must actually be present in the documents, not merely claimed in
    the chat response.
```